A concert venue's operations agent has an in-house tool that releases held seats for public sale. The developer wants those calls gated and plans to set the tool's permission policy to `always_ask`, while keeping the tool's script and ticketing token next to the agent's self-hosted sandbox on the same machine. The setup uses Claude Managed Agents (beta).

The policy covers less than the developer expects. A permission policy determines whether the model's call to a tool runs. It does nothing about other code on the worker's host, including `bash` commands that the agent runs, reaching the custom tool's code or credentials directly. Anthropic cannot enforce the policy against such code.

A custom tool that needs `always_ask` or `auto` should be served from a process that the sandbox can't reach. The developer relocates the seat-release script and its token into such a process and keeps `always_ask` on the tool.